Clicking, mouse movement and scrolling in the browser tool family of the Claude Messages API are split across separate members. Clicks cover `left_click`, `middle_click`, `right_click`, `double_click` and `triple_click`. Mouse members are `left_mouse_down`, `left_mouse_up`, `left_click_drag`, `mouse_move` and `hover`, and scrolling has `scroll` and `scroll_to`. Each is adjusted individually, for example at `configs.hover`, on the `tools` entry whose type is `browser_toolset_20260801`, the browser toolset.